**My understanding is that I should keep Claude in Chrome away from my online banking and passwords. Is that the official advice?**

Yes, that is what Anthropic recommends. It advises against using Claude in Chrome on sensitive workflows, naming banking, financial transactions, health records, password management, anything involving sensitive personal data, and anything with credentials you wouldn't share. The suggested starting point is trusted sites and workflows you already know well, where you're comfortable having Claude take actions. One further condition applies whatever the task: your use of the extension has to comply with Anthropic's acceptable use policy.